# Sign-in redirects in Claude's Office add-ins

Three flows in the Claude for Microsoft 365 add-ins end with the identity provider sending the browser to a page on `pivot.claude.ai`: Google sign-in for Vertex AI, authorization of an MCP (Model Context Protocol) connector, and Microsoft admin consent. In none of them does an access token for the cloud provider, connector or mailbox pass through Anthropic's servers. Signing in with a Claude account is different and involves no redirect.

## What the redirect carries

The first two flows use the OAuth 2.0 authorization-code grant, in which the provider returns a code that is later exchanged for tokens.

| Flow | Redirect target |
| - | - |
| Google sign-in for Vertex AI | `pivot.claude.ai/auth/callback` |
| MCP connector authorization | `pivot.claude.ai/auth/gateway-callback` |

Both URLs contain two query parameters. The `code` parameter is a one-time authorization code and is not an access token. The `state` parameter is a random value that the add-in created before sign-in began.

## What the callback page does

The page is static. It reads those two parameters from the URL, displays a Copy button, and tells the user to paste the value into the add-in inside Office. No server-side logic on the page stores the code, forwards it or exchanges it.

## Where the tokens end up

The add-in performs the exchange itself. It holds the resulting access and refresh tokens in browser storage inside the Office add-in sandbox, and they never reach `pivot.claude.ai`. Each token has a limited audience: the access token goes only to the inference endpoint or MCP server it was issued for, and the refresh token goes only to the OAuth token endpoint.